**How many thinking titles should I expect per thinking block from the Claude Messages API?**

There is no fixed count. One block can stream several titles, and another can finish with none at all. Titles are the short status lines that describe Claude's work during reasoning, available in beta on streamed requests that set `thinking.display` to `"titles"` and send `thinking-display-titles-2026-12-01`.

Design the interface for the zero case. Start your own indicator, such as a spinner or a generic "Working" label, and leave it up until a title arrives. From then on, show the latest title you have received. A screen that waits for a first title before showing anything could stay empty for the whole block.